A helper program on a library-catalog project prints the team's Claude API key, and the developer pipes that output into the `ant` CLI to create an agent. He had also planned to feed the agent's definition in as a YAML document on the same input, and the two now compete.

The `--api-key-stdin` flag makes `ant` take the API key from standard input. Its counterpart, `--auth-token-stdin`, does the same for a bearer token. Both flags consume everything on standard input, leaving nothing there for a request body. The body therefore has to go in flags:

```bash
./print-key.sh | ant beta:agents create --api-key-stdin \
  --name "Catalog Helper" \
  --model '{id: claude-opus-5-6}'
```

Here the pipe carries only the credential, while `--name` and `--model` describe the agent. Agents are a beta resource, which is why the command starts with `beta:`.